A catering planner checks ingredient prices online and calls the developer's own inventory function in between. The developer allowed four lookups and assumed each API call would get a fresh four, but the allowance runs out on the second call.

The `max_uses` limit on Claude's web search tool in the Messages API counts per turn, and one turn can cover several requests. A request continues the existing turn in two cases: it resumes after `pause_turn`, or its last message holds nothing but `tool_result` blocks. Returning the inventory output is the second case, so searches from the earlier request still count.

Searches from earlier requests are left out of the count if Claude ran them from code execution through dynamic filtering, where code filters results first (`web_search_20260209` and later). With a resumption token from Resumable Messages, which is in beta, the limit applies per request instead.